**Troubleshooting entry: a data inventory gives the wrong lifetime for strict tool schemas**

*Symptom.* An internal inventory of Claude API usage says that strict tool schemas "expire 24 hours after the first request" and that "no part of a request is ever retained". Both lines are wrong for strict tool use, the mode that `strict: true` enables to make Claude's tool inputs follow a tool's JSON Schema.

*Cause of the first error.* The API compiles each strict `input_schema` into a grammar and caches the tool schema temporarily. The window of up to 24 hours begins at the schema's latest use. Suppose an agent sends a strict `search_flights` tool at 09:00 on Monday and sends the same tool again at 20:00. The count then runs from 20:00, so the schema can remain cached until 20:00 on Tuesday.

*Cause of the second error.* The line ignores the schema cache and two exceptions for message content. Prompts and responses are normally gone once the API response is delivered. They can be kept longer when the model in use has its own data retention requirements that apply, or when retention is necessary to comply with law or combat misuse.

*Fix.* Replace the two lines with these entries:

- Tool schema: cached for up to 24 hours since last use, through the pipeline that structured outputs also uses.
- Prompts and responses: not retained beyond the API response, subject to the two exceptions above.
- Zero data retention: prompts and Claude's outputs are not stored, and only the JSON schema is cached. Eligibility is qualified, with restrictions on Covered Models.